An enterprise architect is sketching a webhook system so that an internal Model Context Protocol (MCP) platform can launch many business processes at once and gather the outcomes later. Before committing, he asks whether the protocol's designers considered needs like his.

They did, in SEP-1686, the tasks proposal created on 2025-10-20. Among the Amazon use cases it cited were enterprise automation platforms that wanted to dispatch processes concurrently and collect results later without building notification systems of their own, and healthcare and life sciences analyses running upwards of several hours, where retries are undesirable. A task has an ID for querying state and results, up to a server-defined duration after completion, on servers that support it. Tasks shipped as experimental in the `2025-11-25` specification, and the draft specification moves them to the `io.modelcontextprotocol/tasks` extension (SEP-2663).